`group_by[]` on `GET /v1/organizations/analytics/user_cost_report`, the legacy Claude Enterprise per-user cost report, breaks each user's row out by one or more dimensions. It accepts the same values as the bucketed `/cost_report` endpoint. The dimensions `product`, `model`, `context_window`, `inference_geo` and `speed` count toward `limit`, the number of rows per page. The dimensions `cost_type` and `token_type` do not count, so requesting either one can produce a page with more rows than `limit`.

```http
GET /v1/organizations/analytics/user_cost_report?starting_at=2026-03-01T00:00:00Z&group_by[]=product&group_by[]=model
```